# Worked example: running a deployment on Google Cloud (Anthropic managed)

A developer who reaches Claude through Google Cloud (Anthropic managed) wants a deployment to execute now. The Claude API operation for this is the beta endpoint Run Deployment Now, `POST /v1/deployments/{deployment_id}/run`.

On this platform the operation's path follows a prefix that names the Google Cloud project, the `global` location and the workspace, ending in `/invoke`. The developer sends an empty POST, with an access token printed by `gcloud`:

```bash
curl https://claude.googleapis.com/v1/projects/$ANTHROPIC_GOOGLE_CLOUD_PROJECT/locations/global/workspaces/$ANTHROPIC_GOOGLE_CLOUD_WORKSPACE_ID/invoke/v1/deployments/$DEPLOYMENT_ID/run \
    -X POST \
    -H 'Content-Length: 0' \
    -H 'anthropic-version: 2026-10-21' \
    -H 'anthropic-beta: managed-agents-2026-04-01' \
    -H "Authorization: Bearer $(gcloud auth application-default print-access-token)"
```

Next, the developer plans a log line, using the endpoint's example 200 response as a guide to the fields. That response describes a deployment run, the record of one execution, and its top-level `type` is `"deployment_run"`. Alongside `type` it contains `id`, `deployment_id`, `session_id`, `created_at`, `agent`, `error` and `trigger_context`.

For the agent, the developer logs two values from this nested object:

```json
{
  "id": "agent_011CZkYqphY8vELVzwCUpqiQ",
  "type": "agent",
  "version": 1
}
```

The `id` is a string and `version` is numeric. The developer also logs `trigger_context`, which in the example response looks like this:

```json
{
  "scheduled_at": "2019-12-27T18:11:19.117Z",
  "type": "schedule"
}
```

Here the context's `type` is `"schedule"`, accompanied by the `scheduled_at` timestamp. These are example values that illustrate the response's shape.